Answering a permission prompt at every step slows down a vulnerability scan that may already take a while. In Claude Code, the way to let a Claude Security plugin scan move from step to step without those prompts is auto mode, and it is the mode that suits the plugin best. Claude Code still has to stay open until the scan completes.